Marcus lets out a flat in Sheffield and wants a gas safety certificate (CP12) arranged around his shifts as a bus driver. He would like to go from finding the job to paying for it in one sitting. With the Checkatrade plugin, Claude can guide a user through booking a Checkatrade Express job from start to finish. Checkatrade Express is the set of fixed-price options for common, straightforward jobs, and gas safety certificates are among them.

The booking has three parts. Claude collects Marcus's details, gathers the time slots that suit him, and then hands off to secure payment. To begin, Marcus gives Claude the flat's valid UK postcode and says in plain English what he needs; no account, sign-up or login is required.